A maritime lawyer reads the setup options in a contracts assistant and recognizes none of them as her work. She doesn't want to pick the least wrong one.

The cold-start-interview skill in Anthropic's Commercial Counsel plugin (`commercial-legal`, in anthropics/claude-for-legal) lets her decline the boxes. For practices the standard categories assume away, such as international arbitration, public international law, amicus-only work, academic consulting, pro bono panels, tribal court, military justice or maritime, Claude invites a description in the user's own words: what she does, for whom, in what jurisdictions and forums, and what the work looks like.

Claude then builds the practice profile from that description and flags which template fields were filled, adapted, or left empty because they don't apply. The skill's reasoning: "A profile built from a forced fit is worse than a sparse profile built from what's actually true."